Adaptive thinking is a mode of the Claude API's Messages endpoint, requested with `thinking: {"type": "adaptive"}`. In this mode, Claude determines both when to think and how much thinking a request gets. Thinking can help with very hard tasks. Here is a Python SDK request to Claude Opus 5.6 that sets the mode:

```python
import anthropic

response = anthropic.Anthropic().messages.create(
    model="claude-opus-5-6",
    max_tokens=16000,
    thinking={"type": "adaptive"},
    messages=[{"role": "user", "content": "Plan a no-downtime move of a 2 TB orders table."}],
)
```